**Repeated prefixes get cached automatically, right?**

*Every request I send to Claude Opus 5.6 repeats the same history, and I add new rules as `role: "system"` messages to protect the cache. I assume the Messages API spots the repetition by itself.*

It doesn't cache unless you ask. Prompt caching is opt-in, and a request needs a `cache_control` field: either the top-level one, which enables automatic caching, or an explicit breakpoint. In the Python SDK, pass this argument to `client.messages.create`:

```python
cache_control={"type": "ephemeral"}
```

With no such field, nothing is cached and each request pays the regular input token price for the full conversation. Your mid-conversation system messages still apply as instructions, but there is no cached prefix for them to preserve. The conversation must also reach the minimum cacheable prompt length.